Two interns finish their summer at a sports analytics startup, and their Standard seats are removed from the company's Claude Team plan. The developer of the match-recap writer immediately throttles it, assuming the shared Claude API credit has already shrunk.

Removal takes longer to show. Seats removed from a Team plan stay on the plan until it renews, so the pooled monthly API credit might be lower after that renewal rather than on the day of the change.

The pool is the sum of $20 USD per Standard seat and $100 USD per Premium seat, capped at $500 USD. With two Premium and four Standard seats, the startup receives $280 USD a month, and after the renewal the remaining seats give $240 USD. A larger team whose remaining seats still total $500 USD or more would stay at the cap.